When an application needs Claude to read an entire webpage or PDF document that has been specified, the Claude Platform feature for the job is the web fetch tool. What comes back is the full content of the page or document. Anthropic first released this retrieval capability on September 10, 2025, and at that launch the web fetch tool was a beta feature.